"Introduction to Evals" on Claude Academy is meant for people who have a working prompt and no graded eval, an eval being a test on your own cases that gives a number to decide from. Its lessons stick to prompts that run as a single call to the Messages API. Two topics are outside its scope: the course does not cover evaluating agents, and it does not measure latency.